A Medicaid managed care organization (MCO) loading its enrollment feed into the anthropics/healthcare fraud-detection skill gets the value `medicaid` on its coverage spans, while a Medicare Advantage (MA) plan gets `medicare`. The value equals the payer's line of business, so it stays the same across a given payer feed. The skill's LOAD-CLAIMS.md guide puts this value in the `program` column of the `enrollment` table.